**My worker drops a session ID from its queue on any Compliance API 404. This morning it dropped hundreds, all with `Local sessions are not available.` Was that right?**

Those IDs should have stayed in the queue. Local sessions are the ones that run on users' machines, and this 404 describes the endpoints, not a particular session. Every local session call returns it, the list call included, while the endpoints are unavailable to your parent organization. The response does not depend on the session ID, so it tells you nothing about whether a given session was deleted. The condition can also be temporary. Change the worker to recognize this message and keep its queued IDs.